Copying headers from an older shell snippet is tempting for the developer of a crossword-hint app, who wants to register the studio's Amazon S3 bucket with plain cURL. She asks which headers this job really takes.

Registering a bucket is an Admin API task for customer-owned storage, part of the Enterprise Frontier Safeguards (EFS) beta, under which a workspace's Sealed Safety Data goes to a bucket in your own cloud account. With cURL, three headers go on each request:

```bash
-H "authorization: Bearer $ANTHROPIC_AUTH_TOKEN" \
-H "anthropic-version: 2026-10-21" \
-H "anthropic-beta: efs-2026-10-01"
```

`efs-2026-10-01` is the beta value, and `2026-10-21` is the version value. The bearer credential is an access token with the `org:admin` scope, belonging to an account with the admin role. It is short-lived, so a 401 error means she should get a new one.